**Storing a local transcript without scrambling it**

Loading Compliance API local session messages (Claude Enterprise sessions run on users' machines) into a database and sorting them by time can lose the conversation's sequence. One inference call can yield several messages, all stamped with the time of that call, so ties between neighbors are frequent. The sequence in the response is the one to preserve. The shared timestamp is the `created_at` field. For recognizing the same message on a later fetch, use its `id`, which is stable while the turn remains retained.